A student building a recipe chatbot printed the reply field straight onto the page and saw brackets and braces instead of a sentence. Grabbing the first item fixed it until she added web search, when the first item stopped being text.

In the Claude Messages API, the `content` field of a `Message` response is an array of content blocks generated by the model, and each block's `type` determines its shape. A plain reply looks like this:

```json
[{"type": "text", "text": "Hi, I'm Claude."}]
```

Other block types include `thinking`, `redacted_thinking`, `tool_use`, `server_tool_use`, `web_search_tool_result` and `web_fetch_tool_result`. Her code should loop over the array and check `type` rather than assume a position. In Python, on the parsed JSON response:

```python
reply = "".join(b["text"] for b in response["content"] if b["type"] == "text")
```